Moving an agent from the Claude API to Google Cloud leaves the choice of models for status notes between tool calls unchanged. Claude Opus 5.6 and 5.5, Sonnet 5.6 and 5.5, Mythos 5.2 and 5.1, and Fable 5.2, 5.1 and 5 are supported in both places, whether Claude Models on Google Cloud is Anthropic managed or Google managed. Microsoft Foundry (hosted on Anthropic) matches that list too. On all four platforms, this nine-model coverage belongs to the Messages API beta of progress updates.